**Is there a Claude plugin that will just tell me which links on my site are dead?**

Yes. Broken Link Checker is a plugin listed in the Claude marketplace, and its job is to find the broken links and missing images of a website. It can check a whole website or just one page, so you can narrow it to the page you care about. The result is a short list of repairs. Missing images are covered alongside links, which means a page whose links all work but whose pictures are missing is still within its scope. The marketplace listing for Broken Link Checker offers an "Add to Claude" button.